# Pairing session: bringing a second Docker Compose host into an MCP tunnel

*Tomas is checking a Claude Enterprise MCP tunnel that now runs on two hosts. Ines reviews his screen. The tunnel isn't a research preview one; if it were, it would need release 3.0.0 or later.*

**Tomas:** I'm in the deployment directory on the new host, and this printed nothing:

```bash
docker compose logs tunnel-client | grep -E "relay authenticated|at capacity"
```

**Ines:** It only started seconds ago. Empty output that early means you search again. If `relay authenticated` still doesn't show, we treat it as a tunnel client that never connects.

**Tomas:** There it is now. No `at capacity` lines either.

**Ines:** Good, so Anthropic accepted the connect token. Do the lines list every route name?

**Tomas:** Both of ours do.

**Ines:** A missing one would have meant adding that route. On Helm we'd also watch for a pod stuck under `2/2`, which is handled as a rollout that doesn't finish.

**Tomas:** Then we're done?

**Ines:** No. Those lines don't prove that the connection is live right now, or that the domain and certificate are correct. Our server has a connector, so we test with a tool call. Ask Mei to find the connector in her claude.ai connector settings, click **Connect** to sign in, and have Claude use one of its tools. Within 2 minutes, search the `mcp-proxy` log for `request completed`.

**Tomas:** The first host logged a line, and the new host logged nothing.

**Ines:** With several hosts or clusters you read the log on each. Mei repeats the call until both show a new line. The exception is a procedure that names the install to test, and ours doesn't.